Get Review Notice is a Compliance API endpoint, in beta on the Claude Platform, that reads one review notice. Review notices are Anthropic's notices to organizations. The request names the notice through the `notice_id` path segment:

```
GET /v1/compliance/review/notices/{notice_id}
```

Its counterpart for many notices is List Review Notices, at `GET /v1/compliance/review/notices`.